**Q: Max number of memory stores per Managed Agents session?**

Eight. A Claude Managed Agents session supports at most 8 attached memory stores, the beta collections of text documents that carry information between sessions. Each one is a separate `memory_store` entry in the `resources` array, and all of them must be chosen when the session is created, since stores can't be added or removed while it runs. Don't confuse this cap with the limits inside a store: one store holds up to 10,000 memories, each capped at 100 kB. A layout with one shared read-only store and one read-write store uses 2 of the 8.